**Q: I'm new to Anthropic's Small Business plugin. What kinds of reporting mistakes is its report-builder skill told to watch for?**

A: The skill's gotchas file, a reference list of ways a report can look right while being wrong, covers seven failure modes:

1. Comparing a partial period against a full one.
2. Counting the same sale twice.
3. Letting a group disappear instead of showing zero.
4. Publishing grouped rows that don't tie to the total.
5. Re-interviewing the owner about a saved report.
6. Filling in a plausible number for a missing one.
7. Leading with the table.

The file singles out the sixth, the invented number, as the most serious failure in the skill.